Validators in Pydantic v2 have two requirements, according to the Python guide in Anthropic's mcp-builder skill: they need the `@classmethod` decorator, and their methods need type hints. The guide's example, `validate_email`, places `@field_validator('email')` above `@classmethod`. It raises `ValueError` when the value is empty and otherwise returns the value in lowercase.

```python
@field_validator('email')
@classmethod
def validate_email(cls, v: str) -> str:
    if not v.strip():
        raise ValueError("Email cannot be empty")
    return v.lower()
```